**Q: How do I show how full the context window is in my Claude Code status line?**

Use the two fields that Claude Code 2.1.6 added to status line input:

```
context_window.used_percentage
context_window.remaining_percentage
```

The first gives the share of the context window that has been used, and the second gives the share that remains, both as percentages. They were added to make it easier to display the context window in a status line. Pick `context_window.used_percentage` to show consumption, `context_window.remaining_percentage` to show what is left, or display both.